Daniel founded a small analytics company and just lost a deal that the sales notes put down to "price." His first instinct is to cut what he charges.

The competitive-brief skill in Anthropic's product-management plugin, published in the anthropics/knowledge-work-plugins repository, suggests looking closer first. Among its common win/loss patterns, the recurring reasons deals are won or lost, is "pricing structure." According to the skill, this pattern is not always about the competitor being cheaper. Sometimes a different pricing model fits the buyer better, and its example is per-seat vs usage-based pricing, that is, charging for each user or charging for how much is used.

Daniel should find out whether the buyer objected to the amount or to the model. The skill's interview questions for lost deals include "What did you end up choosing? Why?"